**New admin here. My predecessor's notes for adding a Claude product say "check what it carries." What am I supposed to be checking?**

That note refers to "What does it carry?", one of the three questions a Claude Enterprise administrator asks about each new Claude product. The other two are "Who gets it?" and "Does it move risk?".

You are checking two things. First, does the product bring settings or connectors of its own? If so, the decisions your organization made earlier about settings and connectors have to be re-run for this product. Second, will it require more specific grants than the ones you have?

Claude Tag, the Slack surface in beta on the Team and Enterprise plans, is an example: its access is scoped to channels, so earlier per-member grants can't cover it.